A diff of two consecutive requests may flag a model switch where the sole difference is a set of missing system messages, and that flag can be dismissed. It arises when a harness correctly serves a Claude model that refuses system messages mid-conversation. The harness omits them just for that model, moves the instructions and tools that still apply into the request's top-level `system` and `tools`, and retains everything in storage so that a supporting model gets the complete history again. This is how preserved thinking on the Claude API handles `role: "system"` messages on such models.